# Design Review: A Discovery Plan for Agent Skills

A developer adding Agent Skills support to a locally-running coding agent submitted this plan for discovery, the step that finds skills (directories containing a `SKILL.md` file) and loads their metadata:

```
When:   session startup
Scan:   <project>/.<your-client>/skills/
Skip:   nothing
Limits: none
```

**Timing: approved.** Session startup is the right moment to find all available skills.

**Scopes: add one.** The plan covers only the project level, which is relative to the working directory and holds skills for one project or repository. Most locally-running agents also scan the user level, relative to the home directory, where skills apply across all of a user's projects.

**Interoperability: consider `.agents/skills/`.** Nothing in the Agent Skills specification dictates a location, because it defines only the contents of a skill directory. Still, `.agents/skills/` has become the widely adopted convention for cross-client sharing. With it, this agent would automatically see skills that other compliant clients installed, and they would see skills it installs there.

**Extra locations: optional.** Some implementations also scan `.claude/skills/` at project and user level, a pragmatic choice given how many existing skills are installed there. Ancestor directories up to the git root help in monorepos. XDG config directories and user-configured paths are other candidates.

**Skips and limits: change requested.** An unbounded walk risks runaway scanning in a large tree. Exclude directories like `.git/` and `node_modules/`, which will not contain skills, and set reasonable bounds, for example 4-6 levels of depth and 2000 directories at most. Respecting `.gitignore` to avoid build artifacts is optional.